An owner who wants to send just one drafted reply by hand, without approving the whole batch, can copy it from the artifact rendering, where every draft body appears as a copy block (the copy-button component from the style guide). The complete drafts sit underneath the digest and match the order of its drafted list, so the summary stays quick to skim and any reply can be checked before approval. This placement is prescribed by inbox-manager, a skill in the Small Business plugin by Anthropic.